Devon owns a bicycle repair shop and asks Claude for his business overview on a morning when his accounting connection has dropped. He wonders whether the whole report will stall or keep trying the broken link.

The business-pulse skill in Anthropic's Small Business plugin has a rule for this case, called ledger state handling. It applies when the ledger's cash read returns an error, an empty response, or a "not connected" state. In any of those three conditions, the skill tells Claude to mark the entire Cash section as "n/a — ledger unavailable" and to name which ledger failed. Claude is then to continue with the rest of the pulse, and the instruction ends plainly: "Do not retry."

If Devon's ledger is Xero and `get_cash_position` errors, his Cash section carries that label with Xero named, and the pulse moves on.